A chat interface for a sports news site wants to show "searching for..." while Claude looks something up. The developer's stream parser displays the query, then waits for the search results to arrive in pieces that never come.

Server tools on the Claude API, such as web search, send their events in the ordinary server-sent events (SSE) stream. A `server_tool_use` block records a call to a tool that Anthropic runs. When Claude makes that call directly, the block streams the way a client `tool_use` block does: `content_block_start` first, then `input_json_delta` events carrying the input.

The result behaves differently. A block such as `web_search_tool_result` is delivered whole inside one `content_block_start` event and has no deltas. The parser should accumulate deltas for the call's input and read the result straight from its start event. Individual tools can have their own event names where they differ.